The head of customer support at a software company has three problems this quarter. Five new hires need to get up to speed, leadership wants to know what customers keep complaining about, and her agents never know whom to ask about billing internals.

Each problem matches a use that Anthropic highlights for Claude's enterprise search, the feature announced on October 16, 2025, that lets Claude search a company's connected data sources in one place. Anthropic says enterprise search is particularly valuable for onboarding new team members, for answering strategic questions such as analyzing patterns in customer feedback, and for quickly identifying the right internal experts to consult on any topic. Answers draw on the organization's collective knowledge rather than one person's files. Her team would ask these questions in the shared company project once an admin has set it up.